**Whose local session is this?**

Asking the Claude Compliance API for only one person's local sessions, or only one organization's, is not possible at request time, because the local session list has no filter for either. Attribution happens after retrieval: go through the returned session objects and look at the user recorded on each. The field that identifies that person is `user.id`.